Sealed Safety Data lands in two prefixes, `slab/` and `media/`, when a workspace uses an Amazon S3 bucket as customer-owned storage in the Enterprise Frontier Safeguards beta. The IAM role that Anthropic writes it through has a name ending in `ingest`. For reading and listing, Anthropic has a different role whose reach includes a third prefix, `slab-manifest/`, along with `slab/` and `media/`. That role's name ends in `read`.